**A commit message, with notes: upgrading a report generator from Claude Sonnet 5 to 5.6**

> Move report generator to `claude-sonnet-5-6`. Use adaptive thinking at low effort and raise the output limit.

The Python Messages API call before the commit:

```python
client.messages.create(
    model="claude-sonnet-5",
    max_tokens=4096,
    thinking={"type": "disabled"},
    output_config={"effort": "high"},
    messages=[{"role": "user", "content": "..."}],
)
```

And after it:

```python
client.messages.create(
    model="claude-sonnet-5-6",
    max_tokens=20000,
    thinking={"type": "adaptive"},
    output_config={"effort": "low"},
    messages=[{"role": "user", "content": "..."}],
)
```

*Thinking type.* Changing only the model ID would have returned a 400 `invalid_request_error` with this text:

```text
"thinking.type.disabled" is not supported for this model. Use "thinking.type.adaptive" and to minimize thinking, set "output_config.effort" to "low".
```

Claude Sonnet 5.6 refuses `"between_tools"`, the off setting of Claude Sonnet 5.5, in the same way. With `"adaptive"`, the model determines when and how much to think.

*Effort.* The value falls from `"high"` to `"low"`, which is the recommended starting level for code that previously ran with no thinking.

*Limit.* Thinking consumes output tokens, so 4096 becomes 20000. A document workload needs about 16,000 more at `low` effort, as do coding and agent workloads. A classifier, or a chat and support workload, would need only about 1,024 more. The new value stays under 21,333. Any limit greater than that means the SDK requires you to stream the response.

*Still to do.* The request side is finished, but the code that reads the response must also handle thinking blocks before this change ships.